`params.system([system])` sends a system prompt as an array of blocks in the Claude API's Rust SDK (in beta), which lets a `TextBlockParam` marked with `cache_control` serve as a cached system prompt. Once the response arrives, `message.usage.cache_read_input_tokens` shows what was read from the prompt cache.

```rust
use anthropic::types::messages::{CacheControl, TextBlockParam};

let system = TextBlockParam::new(long_system_prompt).cache_control(CacheControl::ephemeral());
let message = client.messages().create(params.system([system])).await?;
println!("Read from cache: {:?}", message.usage.cache_read_input_tokens);
```